Clicks that execute with nobody asked first are what you get from a computer toolset built without an approval callback. The Anthropic TypeScript SDK has no fallback prompt for its beta `computer_toolset_20260801`: absent the callback, every call simply runs. Only the keyboard tools force the issue, because a subclass of `BetaAbstractComputerToolset20260801` with `type`, `key` or `hold_key` enabled must be constructed with the callback. Disabling those three lifts the requirement without blocking key presses carried in a click's, scroll's or drag's `text`. The callback is the option named `confirm`.

```ts
async function confirm(ctx: BetaComputerConfirmContext): Promise<boolean> {
  return askUser(`Allow ${ctx.member}?`); // askUser is your own prompt; show the escaped input too
}
```